**If-then reference card: where staff EFS starts and what stops it**

Enterprise Frontier Safeguards (EFS) for Claude is in beta. Find the rows that describe your company. An *internal organization* is the separate organization in which your own staff use Claude. PHI is protected health information, a BAA is a Business Associate Agreement with Anthropic, and ZDR is zero data retention.

**Choosing a starting point**

| If you... | Then... |
|---|---|
| offer EFS to your customers | create or link an internal organization for staff |
| don't serve Claude to customers | use the standard EFS setup on Claude Platform |
| run customers' traffic on another platform | begin by checking EFS availability |

**Health information and agreements**

| If... | Then... |
|---|---|
| the organization processes PHI | accepting the terms on Claude Platform doesn't give it EFS |
| it processes PHI under a BAA | the answer is the same, because a BAA doesn't alter the rule |
| HIPAA readiness is on | the organization can't get EFS, and the setting can't be turned off |
| you have a BAA | EFS is not currently available on Claude Models on Google Cloud (Google managed) or Amazon Bedrock |
| you have a BAA and Legacy ZDR | use EFS in a new organization |

**Note on the last row.** A company with both a BAA and Legacy ZDR must not confirm that its current organization is free of PHI. The warning covers both channels, the Verification Portal and the Anthropic account team.

**Note on HIPAA readiness.** Keep it off in any internal organization that is meant to get EFS.